**When an advisor edit cannot wait for a new conversation**

Removing or editing the Claude API advisor tool, the beta tool for consulting a second model, invalidates earlier thinking blocks. On Claude Opus 5.6, Claude Sonnet 5.6, Claude Fable 5.2 and Claude Mythos 5.2, every account then gets a 400 from the history-editing check. One setting prevents it, under a second beta, shown here as a Python SDK argument:

```python
betas=["advisor-tool-2026-03-01", "thinking-binding-controls-2026-08-01"]
```

With that beta on, set `thinking.block_binding.prefix_mismatch_behavior` to `"drop_block"` starting with the edited request and keep it on all later ones.